**Removed thinking blocks stay removed**

A removed thinking block must not be restored to a Claude API conversation on a model with preserved thinking, such as Claude Fable 5.1 or Claude Haiku 5.5. Preserved thinking records in each block's `signature` the conversation that produced it, and the API requires a match when the transcript comes back. Thinking generated while the block was absent was produced against a history without it, so putting the block back invalidates that newer thinking.